A sample Claude Cowork prompt for sprint retro prep names its inputs, requests two documents and sets a length budget. It is run with the retro working folder selected and with Linear and Slack connected:

```
Read the just-closed Linear cycle and two weeks of #team-platform and #oncall-platform. Write the sprint retro (shipped, slipped with reasons, themes worth discussing) and a separate on-call handoff (open alerts, toil, what the next rotation should watch). Pull quotes where they help. Keep each section to what's discussable in a 30-minute meeting.
```

The result is a retro for the team's meeting and a handoff for the next on-call rotation.